**Q: For Claude apps gateway on AWS, I assumed every security group rule needs my corporate CIDR. Is that right?**

No. In the AWS example deployment, only the load balancer rule takes a CIDR. The gateway and database rules use `--source-group` to name the group just before them in the chain. Here `$ALB_SG`, `$GW_SG` and `$DB_SG` hold the IDs of the load balancer, gateway and Postgres groups:

```bash
aws ec2 authorize-security-group-ingress --group-id "$ALB_SG" \
  --protocol tcp --port 443 --cidr <your-corporate-cidr>
aws ec2 authorize-security-group-ingress --group-id "$GW_SG" \
  --protocol tcp --port 8080 --source-group "$ALB_SG"
aws ec2 authorize-security-group-ingress --group-id "$DB_SG" \
  --protocol tcp --port 5432 --source-group "$GW_SG"
```

One exception applies: if you run Claude apps gateway on Amazon EKS rather than ECS Fargate, `$ALB_SG` and `$GW_SG` are not used.